**Q: The Airtable connector for Claude is read-only, right? I assumed I'd still have to open Airtable to change anything.**

No, it can write as well as read. According to its listing in the Claude marketplace, the Airtable connector lets you ask questions about your Airtable data, create and update records, and analyze that data, "all through conversation". The listing specifically says you can make quick updates to Airtable without leaving the chat. So a single Claude conversation could include asking about what a table holds, analyzing those records, and then adding a new record or correcting an existing one. Among the tools the connector lists are `create_records_for_table` and `update_records_for_table`, whose names match the record creation and updating that the listing describes.